# Worked Example: A Breach-and-Cure Demand Against a Customer

This hypothetical follows an in-house lawyer using the `demand-intake` skill, part of the litigation-legal plugin in Anthropic's claude-for-legal GitHub repository. The skill gathers context for a demand letter and stores it in `intake.md`. Here the lawyer is preparing a `breach-cure` demand, and the recipient is one of the company's customers.

Suppose the lawyer has answered the intake questions but has not shared the underlying contract and has said little about prior outreach. The skill's instructions have Claude display the draft intake before saving it and call out the weak areas, using the template "Here's the intake. I notice [thin spots]. Before I save, anything to add?" In this case the thin spots would be the missing contract and the sparse outreach history, and the lawyer can fill them in at that point.

The recipient's status as a customer triggers a further instruction. When the counterparty is a customer or known entity, Claude is to flag that the demand should clear conflicts before sending, per `~/.claude/plugins/config/claude-for-legal/litigation-legal/CLAUDE.md`. Claude does not perform that check within `demand-intake`, since it sits in the matter-intake workflow or outside the skill altogether.

Imagine next that the lawyer wants to hear from the business team and speak with outside counsel before any wording is prepared. The design allows for this. No letter comes out of `demand-intake`, because drafting is the work of a different skill, `demand-draft`. The two steps were intentionally separated so that counsel can pause for business input, an outside counsel consult, or insurance tender before drafting begins.